**How to add one reminder after a batch of tool calls in Claude Code**

Use the `PostToolBatch` hook event when Claude should get a single note once a group of tool calls has finished.

**1. Register the hook without a matcher.** `PostToolBatch` has none. It runs once, after every tool call in the batch has resolved and before the next request goes to the model.

**2. Read `tool_calls`.** Besides the common input fields, the hook receives this array, with one entry per call:

```json
{
  "hook_event_name": "PostToolBatch",
  "tool_calls": [
    {
      "tool_name": "Read",
      "tool_input": {"file_path": "/.../ledger/accounts.py"},
      "tool_use_id": "toolu_01...",
      "tool_response": "1\tfrom __future__ import annotations\n2\t..."
    }
  ]
}
```

Each `tool_response` is the content of that call's `tool_result` block. It can be a serialized string or a content-block array, so handle both.

**3. Decide whether the batch is relevant.** For example, check whether any `file_path` in `tool_input` contains `ledger/`.

**4. Return the note.** The `additionalContext` string is injected once before the next model call:

```json
{
  "hookSpecificOutput": {
    "hookEventName": "PostToolBatch",
    "additionalContext": "These files are part of the ledger module. Run pytest before marking the task complete."
  }
}
```

**5. Stop the loop only when needed.** Returning `decision: "block"` or `continue: false` halts the agentic loop before the model is called again. The message is taken from the JSON `reason` or `stopReason`, or from stderr when the hook exits with code 2. It appears to you as a warning in the transcript and remains in the conversation, where Claude sees it once the conversation continues.